Going back to an earlier release of self-hosted Claude Managed Agents, or restoring a backup, can leave the old server without the keys from your encryption key rotation. The log reports this as `sealed under a different encryption key`. Supply those keys to the old server and start it once more. Where they go depends on the platform: the old `.env` with Docker Compose, and the `cma-server-keys` Secret with Kubernetes.